**Why is `NUDGE_TURN` set to 2 and not 1 or 5?**

`NUDGE_TURN` is a constant in your own agent loop for the Claude API's advisor tool (beta). It names the assistant turn before which you insert a reminder if the executor model has not yet consulted the advisor model.

```python
NUDGE_TURN = 2  # inject before this assistant turn if no advisor call yet
```

At the default of 2, the executor has typically had one turn to orient on the task and has not yet committed to an approach, so a plan from the advisor can still shape the work. Treat 2 as a starting point. Consider 3 when simple and complex tasks are mixed, and go higher than N when your executor already calls reliably from turn N.